**Q: What is `mcp__none__none`? I inherited a Claude Desktop 3P config with it in `disabledBuiltinTools`, and it looks like junk. Safe to delete?**

Leave it in if the other entries are all objects, as in this list:

```json
[{ "tool": "WebSearch", "surfaces": ["claude"] }, "mcp__none__none"]
```

Object entries remove a web tool from one part of the app only, and they require Claude Desktop 19.9903.0 or later. If every entry in the list is an object, an earlier version turns off every built-in tool. Keeping one plain name in the list prevents that. `mcp__none__none` suits the job in Claude Desktop on third-party (3P) because it matches no tool, so it changes nothing else.